**`token_type`, `cost_type`, `service_tier`: they all sound alike on the Claude cost report. When do I use which?**

Each grouping on `GET /v1/organizations/analytics/cost` answers its own question.

- `group_by[]=token_type` shows the prompt cache split as money rather than token counts.
- `group_by[]=cost_type` brings back `web_search`, `code_execution` and `session_usage` as separate rows, so those charges can be read individually.
- `group_by[]=service_tier` shows how much of the spend already goes through batch processing.

They can be combined in one request to the Usage and Cost Analytics API, along with `group_by[]=model`, and `amount` is in cents throughout. One exception applies: a Claude Enterprise organization can't split by service tier, so the batch-share view doesn't exist for it.